Upstream pipelines sometimes run late and freshness differs from query to query, so a clock cannot tell a client which day of Claude Enterprise engagement data is newest. A delay far beyond the typical 1-day lag usually points to a pipeline failure at Anthropic, and a lasting gap is a matter for support. For the day-to-day question, ask for the date you want: if it isn't ready, the Claude Enterprise Analytics API answers with a 400 error naming the latest available day.